# Troubleshooting Claude Code: `An npm plugin source must name a registry package`

**Symptom.** A Claude Code plugin fails to install, update, or load, and the error looks like this:

```text
"github:acme/formatter" was not installed: it is not an http or https link. An npm plugin source must name a registry package (name or name@version) or link to a tarball file. For a plugin in a git repository, use a "github", "url" or "git-subdir" source.
```

**Cause.** A marketplace is a catalog that Claude Code installs plugins from, and each plugin's entry in it has a source type. This plugin's entry uses the `npm` source type. Claude Code inspected the entry's `package` value before fetching anything and rejected it. The first part of the message quotes the rejected value and gives the reason.

**What `package` may contain.** Two kinds of value are valid:

* A registry package, written as `name` or `name@version`
* A link to a tarball file

The value `github:acme/formatter` is neither. A plugin kept in a git repository belongs under a `github`, `url`, or `git-subdir` source.

**Fix.** The faulty value is in the marketplace entry, so the change has to come from whoever owns the marketplace.

* If you own it, either replace `package` with an accepted value or convert the entry to a `github`, `url`, or `git-subdir` source.
* If you only install the plugin, report the message to the marketplace owner.